For product-specific Zoom material that supports the work rather than starting it, Claude's Zoom plugin retains the original Zoom reference library. This library is not the primary entry surface of the plugin; its role is to serve as supporting reference. It consists of eight folders under `skills/` in `partner-built/zoom-plugin`: `general`, `rest-api`, `meeting-sdk`, `video-sdk`, `webhooks`, `websockets`, `oauth` and `zoom-mcp`.